A farming cooperative's weather-data pipeline lets Claude request shell commands to clean sensor files. In the first week, three things go wrong: a job runs too long, a requested program isn't installed, and a file is off limits to the pipeline's user. The developer wonders whether each needs its own handling toward Claude.

One reporting shape covers all three with the Claude API's bash tool (`bash_20250124`), where the application runs each command and returns a `tool_result` block in a `user` message. The block carries `"is_error": true`, which marks the call as failed, and only the `content` text differs:

- Timeout: `Error: command did not finish within 30 seconds`
- Missing command: `bash: nonexistentcommand: command not found`
- Permission problem: `bash: /root/sensitive-file: Permission denied`

```json
{
  "type": "tool_result",
  "tool_use_id": "toolu_01A09q90qw90lq917835lq9",
  "content": "bash: nonexistentcommand: command not found",
  "is_error": true
}
```